Ines is opening a small pottery studio and asked an AI assistant for organizations she could contact. The list looked polished, but she has no idea whether the names and phone numbers on it are genuine.

What she needs is a hallucination test. A hallucination here means a source the AI confidently invents that sounds plausible but isn't real. On a topic she knows well, Ines asks Claude or another AI assistant to recommend two or three specific resources, such as a trade association, an industry publication, a regulatory body, or a well-known supplier. She then spot-checks at least one of them. She confirms whether the organization exists, whether the website is right, and whether the contact information is accurate. The result shows her firsthand whether the assistant fabricates sources, and she records what she found.